An empty `CLAUDE_RUNNER_SESSION_ID` and `CLAUDE_RUNNER_SESSION_UUID` in a Claude Code `spawn-runner` hook go with a request that has no session behind it; `CLAUDE_RUNNER_CLIENT_PLATFORM` is unset as well. `CLAUDE_RUNNER_ATTEMPT` reads `0`, but that value alone proves nothing, because session requests may also show `0` in this per-session logging counter, which counts neither retries nor requests. The runner being launched is a standby that registers without a bound session and picks up queued work like a fixed-fleet runner. These are pre-warming requests, sent when `--min-idle` is set in a self-hosted environment (Team and Enterprise plans, public beta).